A reader who wants the checker's verdict on each headline claim opens `forecast_claim_ledger.md`. The simulation's inputs, agent-written code, results and critiques are in `model/`, and the report with numbered sources comes as `forecast_report.md` and as `.html`. For the probability of success and its Monte Carlo error (the movement caused by simulation noise alone), the file is `forecast_summary.json`. All of these are written to `outputs/deliverables/` by a run of Clinical Trial Forecast, from Anthropic's `anthropics/life-sciences` repository.